**How to adapt the Binder Gauntlet use case template**

`binder-gauntlet/DECLARED-USE-CASE.md`, in Anthropic's anthropics/life-sciences repository, is a fill-in statement for teams doing computational design and in-silico screening of protein binders. The file warns that the program granting model access compares an organisation's traffic with what it declared, so the finished text must describe your organisation accurately and must not be stretched over work you are not doing. The guide's advice for editing it runs as follows.

**Fill every bracket.** No bracketed item should survive. List the target classes you actually work on, because a reviewer reads the phrase "named targets in our discovery portfolio" together with that list.

**Mention the sample target if it applies.** A team whose first runs use only the guide's public sample target can add this sentence: "Initial evaluation uses public PD-L1 structures that the guide's sample script fetches from the Protein Data Bank."

**Say where the compute runs.** State whether it is your own cloud tenant or on premises, and that the GPU steps are batch jobs there. The reason given is that a reviewer can then understand why the traffic consists of long tool-driving sessions, with job scripts going out and large result tables coming back.

**Keep contractors anonymous.** If a contract research organisation will express and assay the designs, the results paragraph may say so, without naming the organisation.

**Leave other work out.** Antibody humanisation, clinical protocol review and literature mining are the guide's examples of unrelated activities. They are not to be added to the binder design statement to "cover" them; each belongs in a use case of its own.